The compaction trigger is the input-token threshold at which the Claude API's beta compaction feature starts working. Its default is 150K tokens. Once a request's input reaches that level, the API automatically summarizes the earlier part of the conversation on the server, so the application needs no summarization step of its own. Compaction is meant for long conversations and is available on Fable / Mythos 5/5.1/5.2, Opus 4.6+ and Sonnet 4.6+. The summary comes back as a `compaction` block, which the caller must include in later requests.